**`AADSTS50011` in local Microsoft 365 connector sign-in**

`AADSTS50011` is Microsoft Entra's redirect mismatch error. During sign-in to the local Microsoft 365 connector in Claude Desktop on 3P, it means that the redirect URI named in the message is missing from the local-mode app registration (the Entra app dedicated to this connector), was entered with a different value, or was added under *Web*. That URI is `http://localhost` for browser sign-in, or the platform's broker redirect URI for brokered sign-in. Add or correct it under *Mobile and desktop applications*.